Session labels in the console of a self-hosted Claude Managed Agents server aren't a dependable sign of a pause. The console can list an agent's sessions as **Idle** at the same time that it marks the agent itself **Pausing…** or **Paused**. To learn whether a pause has finished, retrieve the agent and read `status.type`, which becomes `paused`, usually within 30 seconds of the request.